A holder of a Developer API key can send that key in place of an access token when calling the Claude Messages API with cURL. A CI job or similar workload takes its token from Workload Identity Federation. Someone signed in through the `ant` CLI uses that sign-in's token:

```bash
curl https://api.anthropic.com/v1/messages \
  -H "content-type: application/json" \
  -H "anthropic-version: 2026-10-21" \
  -H "Authorization: Bearer $(ant auth print-credentials --access-token)" \
  -d "$BODY"
```

`$BODY` stands for the structured outputs request JSON, and the token comes from `ant auth print-credentials --access-token`.